Who reports a tool run depends on who executes the tool. In a Managed Agents self-hosted sandbox, that is your own sandbox, so the OpenTelemetry tool spans come from the Anthropic SDK rather than the Claude API. The environment worker, in the Go, Python, and TypeScript SDKs, records every tool execution and every outgoing request as a span. After the worker sends a tool result, you find the API span of that request beneath its SDK span. All the worker's spans for a single work item are collected under `anthropic.environment.work`.